**Drawing beside the prompt or in blank space in Claude Code**

From Claude Code v2.1.331, a mod's `ui.render` hook can draw in two extra places. A cell at the prompt's right side, available in the Desktop app and in the Terminal under fullscreen rendering, is the `BesidePrompt` render site. A layer that shows only where the interface is blank, limited to the Terminal under fullscreen rendering, is `Underlay`. The ordering of those cells and layers has its own sites, also from v2.1.331 and matching their site's apps: `BesidePromptList` and `UnderlayList`.